**Our sync job lists plugins while another script fetches other plugin data. Each endpoint gets its own request allowance, doesn't it?**

They share one. List Plugins (`GET /v1/organizations/plugins`), part of the Claude API's Plugins API for Claude Enterprise organizations, is limited to 300 requests per minute, and every Plugins API `GET` request and validation request draws on that same allowance. The limit is counted per organization, namely the one the key was created in. When a key has no organization of its own, the parent organization's allowance applies. Your sync job and your other script therefore need to stay under 300 per minute combined if their keys come from the same organization.